**Q: What Canva rate limit does the social-content-engine skill plan around, and how is generation paced?**

The Okonkwo Mechanical worked example for the social-content-engine skill, in Anthropic's small-business plugin, gives Canva's rate limit as 100 requests a minute. Generation runs one content calendar row at a time, with a 30-second pause between rows.

Claude tells the owner both numbers before starting. For a batch of six Canva rows and roughly 90 API calls, it says: "Canva's limit is 100 requests a minute. Running one row at a time with a 30-second gap, this takes about 2 minutes. Proceed?" During the run, the owner picks a design for row 1, and the 30-second pause follows before row 2.